The workspace page and the **Slack** page are the two broad places where a Claude Tag admin can add access for Claude. Access added on a workspace's page, or a bundle of access applied to that workspace, reaches every channel of that workspace. Access added on the **Slack** page, or a bundle applied there, extends to every channel of every paired workspace. One exception applies: credentials inherited from either level don't reach a channel shared with another company through Slack Connect.